**`Anthropic.APIError` as the last check in TypeScript**

`Anthropic.APIError` is the base class and final fallback for Claude API errors in the Anthropic TypeScript SDK, taking the role that `APIStatusError` has in Python, because TypeScript has no `APIStatusError`. Since `APIConnectionError` (network failure) is a subclass of `APIError` in TypeScript, its `instanceof` test has to come earlier.

```typescript
if (err instanceof Anthropic.NotFoundError) {
  // 404
} else if (err instanceof Anthropic.RateLimitError) {
  // 429
} else if (err instanceof Anthropic.APIConnectionError) {
  // network failure
} else if (err instanceof Anthropic.APIError) {
  // other API errors
}
```